A status line that changes between requests defeats prompt caching when it sits at the front of the system prompt. Anthropic measured the effect on a 20-issue triage job on Claude Sonnet 5 with the 5-minute cache. With a 25-token status line in that position, the job read nothing from the cache and cost $4.24 USD per run on average, ranging from $4.12 USD to $4.47 USD over three runs. That is more than the same job cost with caching turned off.